The Google Cloud clients in Anthropic's SDKs, used with Claude Models on Google Cloud (Anthropic managed), are in beta, and the latest release of each SDK is the one to install. Upgrading has a side effect to plan for. The newest major versions send API version `2026-10-21`, and that version rejects some requests that older code sends. An application moving up a major version may therefore need some of its requests adjusted.